**Worked example: one message to RAINN over Signal**

This example follows a contact through the Signal integration that RAINN, the Rape, Abuse & Incest National Network, built with Claude Code, as its CTO William Bondurant described it to Anthropic.

**The survivor's side.** A survivor of sexual violence opens Signal, looks up RAINN as they would any other contact on the app, and sends a message.

**The connection.** The message travels through a connector that RAINN's engineers built. They took the command-line interface Signal offers for connecting support platforms, wired it into AWS, piped conversations into the victim services console, and added redaction logic to remove personal details.

**The specialist's side.** The conversation appears in the same console that support specialists already work in. The specialist is not logged into Signal and has no second tool to switch to. Bondurant said the exchange is end-to-end encrypted, with no survivor PII (personally identifiable information) retained in RAINN's system and no break in anonymity.

**Who responds.** A person answers. RAINN's support specialists are trauma-informed professionals who staff the National Sexual Assault Hotline and give free, confidential crisis intervention and support around the clock to survivors and their loved ones. The organization has connected survivors with confidential support through the hotline and online services for over 30 years.

**Where AI sits.** No bot greets or sorts the survivor. RAINN's guiding principle is that AI should connect survivors with human support faster and should not replace people. In Bondurant's words: "Our mission is to put a survivor in contact with a trained human. Everything Claude does at RAINN is on the way to that connection, not in place of it."